Standard Claude Desktop, the mode where users sign in to claude.ai, doesn't show, import, or upload the chats, tasks, projects, and memory held in the application-data directory of Claude Desktop on third-party (3P). This holds on devices where the migration to Claude Enterprise isn't turned on. The standard mode still touches that directory in two ways. It reads and writes some settings files there, such as the user's choice of mode. It also reads the Code session records in `claude-code-sessions/`, which lets it avoid listing those sessions or deleting their folders.